Before Claude Cowork can score competitor flows from local files, it needs to reach them, and it needs somewhere to put the result. One folder on the user's computer serves both purposes once access is granted in the Claude desktop app. A folder such as `Competitive / Teardown-Q2` might hold `competitor-a-onboarding.png`, `competitor-b-checkout.png` and `heuristic-rubric.pdf`, along with competitor help-center PDFs and the team's current screens. This is called the working folder, and the scored teardown lands there too.